Lucía, a backend engineer, chose a default model in her Claude Code settings, yet sessions start on a different one. She has checked every settings file and found no conflicting value. An old line in her shell profile exports `ANTHROPIC_MODEL`.

Some Claude Code keys have a command line flag or environment variable that overrides the settings value regardless of which file set it. `ANTHROPIC_MODEL` overrides the `model` setting, and `--model` overrides both for a session. Environment variables are not a level in the precedence stack; which one applies is decided key by key. `ANTHROPIC_DEFAULT_MODEL`, for example, applies only when no file sets `model`.

Lucía unsets the variable and starts Claude Code without `--model`. For other keys the first step is the same, to unset the variable or drop the flag, but whether the settings value returns depends on the key.